**Q: I assumed I could switch on Claude in Chrome for my whole team by putting it in the project's settings files. That still works in Claude Code, doesn't it?**

No, that route was closed in Claude Code 2.1.290. The release changed Claude in Chrome so that a project's settings files can no longer turn it on. Users enable it in one of three ways: with the `--chrome` flag, with the `/chrome` command, or in their own user settings.

The same version also changed a Claude in Chrome time limit. A `browser_batch` call gets 90 seconds before it is reported as timed out, up from the previous 60 seconds.